Starting graded work from Python on Claude Managed Agents (beta) takes a session ID and an event list. A normal session is created with an agent and an environment, and its `id` is then used to send the task, the rubric and an optional iteration limit. Together those values form a `user.define_outcome` event.

```python
session = client.beta.sessions.create(
    agent=AGENT_ID,
    environment_id=ENVIRONMENT_ID,
    async_tools={"type": "enabled"},
    title="Financial analysis on Costco",
)

outcome = {
    "type": "user.define_outcome",
    "description": "Build a DCF model for Costco in .xlsx",
    "rubric": {"type": "text", "content": RUBRIC_MD},
    "max_iterations": 5,
}
client.beta.sessions.events.send(session_id=session.id, events=[outcome])
```